During shutdown, Fatima's data-entry agent sometimes loses its remote-desktop connection while a keystroke or screenshot is still under way. Her cleanup code disconnects first and tidies up everything else afterwards.

The order is the problem. Her class extends `BetaAbstractComputerToolset20260801`, the base class for beta computer toolset drivers in the Anthropic TypeScript SDK. The base `close()` waits for calls in flight, so an override has to await it before releasing the backend, which is her own object that talks to the desktop:

```ts
override async close() {
  await super.close(); // first: it waits for calls in flight
  await this.backend.close();
}
```

With `await super.close()` on the first line, any running tool call finishes while the connection still exists. Her application remains responsible for calling `desktop.close()` on the driver instance, since the SDK's tool runner never does so.